Leaving the managed-agents beta header off a request makes the Claude Managed Agents thread endpoints behave as if they weren't there, because they are gated behind the beta. A mistyped path or an incorrect session or thread ID produces the same outcome on a stream URL. In all of these cases the status code returned is 404. Check the URL and its IDs, and confirm that the `managed-agents-2026-04-01` beta header is being sent.